A freelance developer checks on a running job from his browser and sees a notice that part of the conversation may be absent. His routine has been to click each time to get the page to fetch the rest.

The notice reads "Some messages may be missing", and it can show in cloud sessions and Remote Control sessions in Claude Code on the web. Claude Code 2.1.336 (December 3, 2026) improved how the page handles it: the page usually continues its attempts to load those messages by itself, with no click needed.

He can therefore wait a little when the notice appears rather than acting at once. The automatic retry happens usually, not always, so there can still be occasions when the page does not keep trying.